# Design note: how the Claude apps gateway database is protected on AWS

Claude apps gateway, the private endpoint between Claude Code clients and a model upstream such as Amazon Bedrock, stores session state in Postgres. This note describes the layers around that database in Anthropic's AWS example, which is a working configuration for customer-managed infrastructure rather than a supported production deployment.

**Placement.** The store is an Amazon RDS for PostgreSQL 16 instance of class `db.t4g.micro`, created with `--allocated-storage 20`. Its database is `claude_gateway` and its master user is `gateway`. A DB subnet group puts the instance in the VPC's private subnets, and the flags `--no-publicly-accessible --storage-encrypted` leave it without a public address and with encrypted storage.

**Network reach.** The database's security group, `claude-gateway-db`, is the last link in a chain of three. Port 5432 is open only to the gateway. The gateway's group, `claude-gateway-svc`, opens 8080 only to the load balancer, and the load balancer's group, `claude-gateway-alb`, opens 443 only to the corporate network's CIDR. No other inbound traffic is allowed. On EKS the load balancer and gateway groups go unused.

**Transport.** A parameter group from the `postgres16` family requires TLS on the server side, so a client that attempts a plaintext connection is rejected:

```bash
aws rds modify-db-parameter-group --db-parameter-group-name claude-gateway-db \
  --parameters "ParameterName=rds.force_ssl,ParameterValue=1,ApplyMethod=immediate"
```

**Access to the connection string.** The Postgres URL is kept in AWS Secrets Manager as `gateway-postgres-url`, and a secrets-read policy governs who can fetch it. On ECS that policy belongs to the execution role, while the Bedrock invoke policy belongs to the task role. The EKS track drops both ECS roles and attaches the same two policy documents to an IRSA (IAM Roles for Service Accounts) role.